Before spending GPU time on her own project, a structural biologist wants to try the binder design workflow on a practice target and see the whole thing run once.

The quickstart for Binder Gauntlet, a Claude Code skill from Anthropic's `anthropics/life-sciences` repository, supplies a public sample target for this. After installing the skill, she runs these lines in a terminal:

```bash
git clone https://github.com/anthropics/life-sciences ~/life-sciences
mkdir ~/binder-run && cd ~/binder-run
sh ~/life-sciences/binder-gauntlet/sample/fetch-sample.sh
cp ~/life-sciences/binder-gauntlet/TOOLS.md.example TOOLS.md
```

The first line clones the repository into `~/life-sciences`. The second makes the working folder `~/binder-run` and moves into it. The third runs `fetch-sample.sh`, which fetches the sample target. The last copies the template `TOOLS.md.example` to `TOOLS.md`, the file she then fills in to tell Claude how to call each tool on her machine.